**When Claude's computer toolset zooms in on part of the screen, are those coordinates my monitor's physical pixels? I assumed they were.**

They aren't. For the `zoom` tool in the Claude API's beta Messages reference, region coordinates are in the full-screenshot space, not physical display pixels, so the numbers should be read against the full screenshot. The input type is `BetaComputerZoomInput`, and its `region` field is an array of exactly four numbers (`minItems: 4, maxItems: 4`) in the order (x0, y0, x1, y1). The tool takes a screenshot of the rectangle those numbers describe:

```json
{ "region": [100, 200, 500, 400] }
```

An array with three or five numbers does not fit the schema.